**Q: What's the difference between `Skipped sources` and `Partly applied sources` in Claude Code's `/status`?**

Both lines name a managed settings source that made it to the machine but that Claude Code didn't select. They differ in why, and in whether anything from the source applies.

`Skipped sources` means Claude Code selected a different source instead. The line requires v2.1.242 or later.

`Partly applied sources` appears when the developer is signed in to an Enterprise Admin Console organization and some of the named source's settings apply alongside the organization's settings. That line requires v2.1.336 or later.

Either way, delivery worked: the source reached the machine, so look at source selection rather than at your deployment tooling.